**Project notes that survive a prompt swap**

Ines builds a data-cleanup agent for a logistics company with the Claude Agent SDK. She replaced the built-in prompt with her own string and assumed that her repository's CLAUDE.md instruction file would stop reaching Claude, so she began pasting its contents into every request.

The copy is unnecessary as long as her `settingSources` option loads that file. During an Agent SDK session, Claude Code adds system reminders: messages placed in the conversation alongside the prompts that her code sends, to give Claude context such as the contents of CLAUDE.md files. They are sent in the conversation and not in the system prompt. For that reason, most of them reach Claude whether `systemPrompt` is the `claude_code` preset (the prompt that the Claude Code CLI uses) or a string that she wrote herself.